**Q: Too many GUIDs. Which one goes in `audience` on the federation rule: the managed identity's client ID?**

No, that one shows up in the token as `azp`. In an Anthropic federation rule for v2.0 Microsoft Entra ID tokens, `audience` takes the client ID of the app registration that represents the Claude API audience, the `<APP_ID>` GUID returned when you created it. These are the two claims in a decoded managed identity token:

```json
{
  "aud": "<APP_ID>",
  "azp": "<IDENTITY_CLIENT_ID>"
}
```

The audience match always applies in Workload Identity Federation (WIF), and the rule's `audience` must equal the token's `aud` exactly. Copy the value from a decoded token. If that token's `ver` claim is `1.0`, claim names and values differ.